Link sharing and individual access to a Claude Design project are logged separately by the Claude Compliance API (`GET /v1/compliance/activities`). A grant to an individual member shows up as `design_project_member_added`. A change to the link's audience, or to whether people opening it may "view", "comment", or "edit" (the resulting value is in `new_link_permission`), shows up as `design_project_sharing_updated`, whose object name is `DesignProjectSharingUpdated`.